**Which models does the orchestrator-pattern cookbook pair up, and how far apart are their prices?**

The Claude Cookbook notebook "Orchestrator pattern: big models for planning, small models for execution", published July 2, 2026, builds a Managed Agents team with a Fable orchestrator and Sonnet workers. It lists these rates in dollars per million tokens (MTok):

| Model | Input | Output | Cache read |
|---|---|---|---|
| `claude-fable-5-1` | $10.00 | $50.00 | $0.25 |
| `claude-sonnet-5-5` | $2.00 | $10.00 | $0.20 |

At those rates `claude-fable-5-1` costs five times as much as `claude-sonnet-5-5` for input and output, while the cache-read gap is much narrower. The notebook takes the figures from the pricing page and uses them only for its all-frontier what-if. Its real bills come from the API's server-side `usage.list_cost`.